Kwame maintains a build server and wants Claude to log in from the team's Slack channel and check disk usage, the way he does from his terminal with SSH. He asks the admin to allowlist the server's hostname and its port, expecting that to open the way.

That won't work in Claude Tag (Claude in Slack). A domain entry allowlists a hostname for requests that the channel's sandbox sends through Agent Proxy, the proxy at the sandbox's network boundary. Agent Proxy carries only HTTP and HTTPS. A protocol that isn't HTTP, such as SSH, can't cross it, so a domain entry doesn't make a host reachable over SSH, whichever port is listed. If the information Kwame wants is available from a service with an HTTP API, the admin can allow that host with a domain entry, or add a connector when it needs a credential.